**I've got a long form-checking script. Won't bundling it in an Agent Skill eat my context window? I was going to ask Claude to write the checks on the fly instead.**

Bundle the script. Claude can run a Skill's utility scripts through bash without loading their full contents into context, and only the output consumes tokens. A call like this one costs the tokens of its result, either "OK" or a list of conflicts:

```bash
python scripts/validate_boxes.py fields.json
```

For deterministic operations, a script is the preferred choice. Write `validate_form.py` once and ship it with the Skill instead of asking Claude to generate validation code. Pre-made scripts are also more reliable than generated code and keep behavior consistent across uses.